**A conversation at handover: who decides when a thinking block is unreadable?**

An engineer taking over a Claude API agent asked the previous owner about its preserved thinking setup, in which `thinking` blocks from earlier turns are replayed with each request.

"The config has `prefix_mismatch_behavior` set to `"error"`," she said. "So if someone points a Claude Fable 5.1 conversation at Claude Opus 5, I get an error?"

"As of 2026-09-03, no," he said. "That mode makes edits to earlier content loud. A change of model doesn't fail the request, so don't count on `"error"` to tell you about one."

She asked why the setting did not reach that far.

"Because two separate checks run on a replayed block. The model check goes first. It asks whether the model reading the block is the one that produced it, or one of a fixed set of other models that read that model's blocks. Only after that does the prefix check ask whether the conversation before the block is unchanged."

"And my setting belongs to the second one."

"Right. They share one response, which makes them easy to confuse."

"Then where is the equivalent switch for the model check?"

"There isn't one. It has no error setting. As of that same date, when the current model can't read a block, the API drops the block and doesn't reject the request. Claude Opus 5 can't read Claude Fable 5.1 blocks, so in your example they are left out of that call, the dropped tokens aren't billed, and your `messages` array still holds them."

She wrote down two tasks: record the `model` of every turn in the agent's own logs, and read the Preserved thinking page for the current rule.